An operator whose Model Context Protocol (MCP) server has both legacy clients and updated clients can serve the two groups from the same server. Updated clients use the new stateless RPCs, including `server/discover`, and legacy clients keep using the old `initialize` RPC, which the server continues to implement. This arrangement is permitted but not required: it is a MAY in the backward compatibility rules of SEP-2575, "Make MCP Stateless", a Final-status proposal created on 2025-06-18.